Tenants report leaking taps and broken heaters through a maintenance portal, and the property firm wants several looks to compare. The developer added "don't use cream" to the prompt for Claude Opus 4.8 and later tried "make it clean and minimal." The cream background went away, yet every new draft shared one replacement color scheme.

This result is typical for Claude Opus 4.8. Its default house style (cream background, serif display type, terracotta or amber accent) is persistent, and generic instructions tend to move the model to a different fixed palette rather than give variety. Two approaches work reliably in their place. The prompt can specify a concrete alternative, such as exact hex colors and a typeface, which the model follows precisely. The prompt can also have the model propose options before building, and that approach fits a firm that wants to compare looks and choose one.